**My issuer is `https://kubernetes.default.svc.cluster.local`, which nobody outside can reach. Do I paste the whole `kubectl` key output into the Claude federation issuer?**

Only part of it. For Workload Identity Federation (WIF) with the Claude API, an issuer that isn't publicly reachable uses the **inline** JWKS source, where you supply the cluster's keys directly. Fetch them from inside the cluster:

```bash
kubectl get --raw /openid/v1/jwks
```

The result is wrapped as `{"keys": [...]}`. Drop that wrapper and copy just the contents of the `keys` array into the issuer:

```json
{
  "name": "onprem-k8s",
  "issuer_url": "https://kubernetes.default.svc.cluster.local",
  "jwks": {
    "type": "inline",
    "keys": [{ "kty": "RSA", "kid": "...", "n": "...", "e": "AQAB" }]
  }
}
```

These values apply whether you use the Claude Console wizard or the Admin API.